Kind `file` is the attachment type for formats such as docx and pptx in a `/claude-api hillclimb` eval of a Claude app. The full report viewer gives these Office documents no preview. Each one shows as a download chip, which is the treatment for any kind outside the rendered set of `image`, `svg`, `html`, `pdf`, `json` and `text`.

```json
"attachments": [{"kind":"file","ref":"v2/out/case_3.pptx"}]
```